A two-person studio makes a screenwriting app for the Mac. They want each installed copy to prove that it is authentic and then reach Claude directly, and they need to know which library does this and whether it runs on their current test machines.

The library is Claude for Foundation Models, a Swift package found at github.com/anthropics/ClaudeForFoundationModels. It is how iOS and macOS apps use App Attest, the method that lets a genuine app installation call the Claude API with a short-lived token in place of an API key.

Two conditions affect the studio's schedule. The package is in beta and requires the OS 27 betas, so their test Macs need that beta software. Its APIs might also change during the beta, so the Swift code that they write now may need updates later.